A market-research agent built on Claude hands pieces of each job to helper agents. Its developer has spent three rounds changing the effort setting, and the test score has stayed flat. The logs show only the lead agent's turns, so nobody knows what the helpers ran with.

The helpers are subagents, and they need a wiring check before a hillclimb, the loop of changing the app and rerunning a fixed eval. The developer should confirm two things. First, the parameters being iterated on (model, effort, prompt) must actually reach every subagent. Second, the traces must capture the subagents' turns. A knob that silently fails to propagate makes every round spent on it a no-op. Until propagation is confirmed, the flat score says nothing about whether the effort setting matters for this agent.